`platform_vault_credential_deleted` is an activity type in the Claude Compliance API feed at `GET /v1/compliance/activities`. It records the permanent deletion of a vault credential on the API platform. A vault is a workspace-scoped container for credentials that agents use to reach external tools. The object carries `credential_id` for the deleted credential, `vault_id` for the vault it belonged to, and an optional `workspace_id` that can be null. An excerpt of such an activity:

```json
{
  "type": "platform_vault_credential_deleted",
  "credential_id": "vcrd_01HX...",
  "vault_id": "vlt_01HX..."
}
```